The `agent.message` event delivers the agent's text to the client in Claude Managed Agents, but with async tools (beta) it doesn't cover everything that the agent writes. Text written in the same response in which the agent starts a script or a wait might have no `agent.message` event, so it might never reach the client. To make a report more likely while scripts are open, the client sends a message that asks the agent for one.